An @-mention in Claude Code attaches a file to the message before anything is sent, so the file is in the first request and needs no Read call. Compare three prompts: "the tests are failing" leads to greps and file reads that linger in the context, "Fix the failing test in utils.test.ts" costs one Read call, and "Fix the failing test in @utils.test.ts" costs none. The file occupies the same room in the context either way. One mention per conversation is enough, because repeating it on a later turn generally attaches a second copy.